Reports from Google Search Console and Bing Webmaster can be pulled into Claude through a plugin from the Claude marketplace. The listing says that a component called Markifact's SEO MCP fetches them, covering both the Google and the Bing reporting tools. This component belongs to SEO by Markifact, a search engine optimization plugin whose listing describes tracking rankings, traffic and indexing in Claude.